**Q: We score Claude's generated code with unit tests, and I'd always assumed tests make an eval objective. How would I even know if they're letting bad solutions through?**

Test-based graders can be too lenient: if the tests aren't thorough enough, a wrong answer passes and counts as a success. Running tests automatically doesn't guarantee they cover the mistakes that matter.

You can check this directly. Write an answer yourself that is deliberately wrong but plausible, then run it through the grader and confirm it fails. For a sorting task, for example, you might submit a function that sorts correctly but drops duplicate values. If the grader passes your flawed answer, the tests have a gap, and they need strengthening before you rely on the scores.